**I assumed the compliance feed would show which tags a new workspace was given. I only see a number. Am I missing a field?**

You aren't missing anything. In the Claude Compliance API (`GET /v1/compliance/activities`), the `platform_workspace_created` activity reports tags only through `tag_count`, an optional number saying how many tags the workspace had at creation. The tag keys and tag values are never recorded in the activity, so no filter or parameter will bring them back from this record. A workspace created with three tags shows a `tag_count` of 3 and nothing about what those tags say. Because the field is optional and nullable, your parser should also handle records where it is missing or null.